Reviewing a pull request for an internal support bot, Kofi finds that a teammate copied tool-calling code from the Claude Cookbook "Tool evaluation" notebook (September 10, 2025; Python, `claude-sonnet-4-6`). One line builds a string from the tool name and executes it:

```python
tool_response = eval(f"{tool_name}(**tool_use.input)")
```

That line is there for demonstration purposes only, as a way to call tool functions dynamically. The notebook's own comment says that production code should use a safer dispatch mechanism, such as a dictionary of functions. Dispatch here means choosing which Python function runs when Claude names a tool.

Kofi asks for a replacement that maps each tool name to its function:

```python
TOOL_FUNCTIONS = {"lookup_ticket": lookup_ticket}

tool_response = TOOL_FUNCTIONS[tool_use.name](**tool_use.input)
```

In this example `lookup_ticket` is the team's own function, and `tool_use` is the block in which Claude requested the call.